**Q: Where in the code do the guardrails actually run for the merchant MCP server in anthropics/commerce-agents? I want to audit them.**

There are two places to look. Guardrails first run when the backend stages a change, which involves `ChangeLedger` in the module `merchant_agent.changes`. They run again in `check_apply_change`, found in `merchant_agent.gates`. This matches the merchant-mcp-server's tool table, where the five staging tools (such as `stage_price_update` and `stage_promotion`) carry guardrails and the live write, `apply_change`, has them re-checked. For a written list of what the executor enforces, read `docs/safety.md` in the repository. The executor is `merchant_agent.executor`, which runs the server's tools.